**Quick one: is `eager_input_streaming` ZDR eligible?**

Yes, with a condition. `eager_input_streaming` is the per-tool field that turns on the Claude API's fine-grained tool streaming, the stable feature that sends a tool's input to your client as Claude generates it, without server-side buffering or JSON validation. The feature is eligible for zero data retention (ZDR). That eligibility comes with restrictions for the group of models that Anthropic calls Covered Models. If the model in your request is a Covered Model, those restrictions apply.